**Saw "TTFT" in a pull request for our streaming Claude chat. What is it measuring?**

TTFT is short for time to first token. The clock starts when the prompt is sent to Claude and stops when the model generates the first token of its response. The time spent generating the rest of the reply falls outside the measurement.

It probably came up because your chat streams. With streaming, the model begins sending its response before the full output is complete, and users see the text in real time. TTFT is particularly relevant in that setup, where the aim is to give users a responsive experience from the moment they submit a message.